**The five special cases of EFS onboarding**

Special cases change how a platform onboards an end customer to Enterprise Frontier Safeguards (EFS, beta) on Claude Models on Google Cloud (Google managed). There are five:

| Case | Action |
| --- | --- |
| Already has a user profile | Mark it as eligible instead of creating one |
| Buys API access from the platform | Create the profile with `access_type` set to `passthrough` |
| Serves Claude to their own customers | Follow the customer eligibility rules |
| Needs their own bucket | Follow the rules for customer-held keys and buckets |
| The product's users can't prompt the model | Follow the rules for those products |